**Locating where a Claude API prompt cache broke**

When cache reads collapse in a multi-turn conversation, the `usage` fields tell you that the cached prefix broke but not where. Prompt caching on the Claude API matches exact bytes, so request N must survive unchanged as the opening of request N+1, with only the newly added turn following it. To test that, capture whole request bodies for a few turns in a row, drop the `cache_control` markers, and look for the earliest spot where two neighbors disagree within their shared region. That spot is the invalidator, and the technique is a diff of adjacent request payloads.